**Search accuracy dropped after adopting the Haiku coding prompt**

*Our Claude Haiku 4.5 assistant fixes bugs but also does plenty of web research. Since we swapped in Anthropic's coding-focused advisor prompt, research answers seem worse. Plausible?*

It matches Anthropic's measurements. That block, written for the Claude API's advisor tool (beta), makes the executor model consult the stronger advisor model more readily; it begins "Consult a stronger reviewer who sees your full conversation transcript." On an internal browse-comprehension benchmark (n = 1,266), a close variant lost roughly 4 percentage points of accuracy relative to the built-in default.

A workload mixing coding with substantial lookup or retrieval has two options. Go back to the standard suggested timing and advice blocks, or use the Haiku coding block only when a workload-type signal that you already compute marks the job as coding.